`/miro-code-review` is a development skill in the Miro plugin for Claude Code. It turns any pull request (PR) into a visual code review on a Miro board. The review includes a file-changes table, architecture diagrams and summary docs, and it is linked back from the PR.